The Conviso MCP Server, a Claude marketplace plugin for working with the Conviso Platform from Model Context Protocol (MCP) clients, includes curated shortcuts for its most common writes. With them a client can change an issue's status and create vulnerabilities, projects, assets and tickets. The shortcuts also run DAST (dynamic application security testing) and trigger an AI-pentest. They are provided alongside the server's generic allowlisted mutation engine.